**Asana tag endpoints**

`POST /tags` creates a tag in the Asana REST API, with `name` and `workspace` in the `data` body. The asana-api skill in Anthropic's claude-tag-plugins repository documents three further calls that connect tags with tasks:

```
POST /tasks/{task_gid}/addTag
POST /tasks/{task_gid}/removeTag
GET  /tags/{tag_gid}/tasks
```

Both `addTag` and `removeTag` expect a `tag` field under `data` that holds the tag's gid, its string identifier. The `GET` lists the tasks that carry the tag.